"The small grey box under the second chart, to the left of the dropdown" is Amara's third attempt to describe a field in her school's crowded grading dashboard. Typing out where things sit is taking longer than the task itself.

Visual context sharing in Claude in Chrome is the quicker route. Amara can give Claude visual information directly in two ways: by uploading an image, or by capturing a screenshot of a specific region of the screen. Either one points Claude to the exact button, field, or detail she means, which is much faster than describing a complex layout in words. She captures the area around the grey box and adds her request in the side panel chat. Claude in Chrome is a Google Chrome extension available on Pro, Max, Ultra, Team, and Enterprise plans.